A plugin marketplace directory can be tested for synchronization into claude.ai by packing it as a `.zip` file and uploading it to the Claude API. The marketplace is neither connected nor stored as a result, since the call only checks whether it would synchronize. The upload goes to this path:

```
POST /v1/organizations/plugin_marketplaces/validate_archive
```

Its name is Validate Plugin Marketplace Archive.